**Switching Claude off for a whole Slack workspace**

An admin can stop Claude across a workspace by storing `false` at the workspace level with Update Slack Workspace:

```json
{"settings": {"enabled": false}}
```

Channels in that workspace that store no value of their own inherit the `false`. A channel that stores `true` keeps Claude on, since the nearest level's value is the one that applies. With no value at any level, Claude is on. The boolean behind this behavior is `enabled`, a setting of the Claude Tag API (beta, Claude Enterprise organizations only).